**Q: Do you pay a premium to unlock Claude Mythos, or is there some other gate?**

The gate is verification, and the rates carry no premium. Claude Mythos 5.2, Claude Mythos 5.1 and Claude Mythos 5 are listed as limited availability. A limited-access model is open only to organizations that have been verified through one of Anthropic's verification programs, such as the Cyber Verification Program. To request access, your organization applies to whichever program covers its use case.

Each Mythos model is priced exactly like the Claude Fable model with the matching version number. Mythos 5.2 and Fable 5.2 both cost $8 for base input and $40 for output per million tokens. Mythos 5.1 matches Fable 5.1, and Mythos 5 matches Fable 5, at $10 and $50.